**Itemized cost rows carry no request count**

Splitting Claude spend by kind of charge or kind of token comes with a trade-off: the amounts remain, but no row reports how many requests it represents. Code that parses these rows has to expect `null` there rather than a number. The field in question is `requests`, inside the `cost` object from `GET /v1/organizations/analytics/cost` in the beta Usage and Cost Analytics API, and the groupings responsible are `group_by[]=cost_type` and `group_by[]=token_type`.